A novelist named Owen uses Claude mostly to talk through plot problems. He linked his Google inbox so he could look up his editor's notes, and now he wonders whether Claude is going through his mail at other times as well.

With the Gmail connector, Claude searches email only when a request calls for it. A question about pacing in chapter three gives it no reason to search. "What did my editor say about the ending?" does, and by default Claude then searches and reads without asking first, retrieving the minimum information needed to answer.

The exception is Claude Duet, which checks connected apps every few hours. If Owen uses Claude Duet with Gmail among his connected apps, the request-only rule doesn't hold there, and he should expect those periodic checks.